In one measured eval search for lower cost on a Claude-powered app, two configurations tested in round 2 both came in slightly under the ranges the optimizer had forecast. The optimizer acknowledged the miss and re-centered its estimates. For round 3 it had named an outcome that would declare the prompt lever dead, and that condition is what exposed the lever as a no-win. The case shows the effect of requiring intervals and falsifiers before measuring: every round corrects the optimizer's forecasts.